**I've set per-tool controls on a connector for our organization. I figured those also gate the skills Claude Code loads from it. Do they?**

They don't, because per-tool controls don't apply to skills. To restrict a connector's MCP skills together with its unconfigured tools, open the connector in **Organization settings > Connectors** and change **Default restriction for unconfigured tools** to one of these values:

- **Restrict to Always ask**: Claude needs approval each time it loads a skill.
- **Restrict to Blocked**: no skill loads, including typed commands, which are the skill commands that users enter themselves.

Both values affect unconfigured tools as well as skills. To block only the skills and keep the tools available, turn off the **Skills from this connector** switch instead.